A team on Amazon Bedrock or Amazon Bedrock (bedrock-runtime) can have Claude size its own reasoning in Messages API calls, but neither platform lists that capability for Managed Agents. Using it with both APIs calls for one of three other platforms: Claude Platform on AWS, Claude Models on Google Cloud (Anthropic managed), or the Claude API. The capability in question is adaptive thinking, in which Claude determines for each request whether to think and how much.